**URL for listing sessions on Claude Platform on AWS? Where does the region go?**

The region goes in the hostname. To call List Sessions, the beta Claude API endpoint that returns Managed Agents sessions, on Claude Platform on AWS, send a GET request to:

```
https://aws-external-anthropic.$AWS_REGION.api.aws/v1/sessions
```

Here `$AWS_REGION` is a shell variable holding your AWS region, placed between `aws-external-anthropic.` and `.api.aws`. The path, `/v1/sessions`, matches the path on `api.anthropic.com`. The region appears a second time in the SigV4 signing string, `aws:amz:$AWS_REGION:aws-external-anthropic`, so one variable covers both places. The request also sends `anthropic-version: 2026-10-21` and `anthropic-beta: managed-agents-2026-04-01`.